# Questions and answers: getting things back in Claude Code

The answers below cover features that Claude Code 2.1.361 added on January 6, 2027.

**I rewound further than I meant to. Are those messages gone?**
Not if you act at once. The `/rewind` menu gained an undo, and right after a rewind it can bring back what you rewound.

**Does that undo cover files, or only the conversation?**
It covers both the messages and the files that the rewind took back.

**My conversation was compacted. Can I still read what came before?**
Yes. Outside fullscreen, press ctrl+o to open the transcript, then press `o` to read the messages from before the compaction.

**Claude Code reports that `~/.claude.json` is damaged. What can I do?**
Look at the choices in the dialog that appears. Version 2.1.361 added one that restores a backup.

**A plugin marketplace failed to install. Where is the error?**
Type `/plugin errors`, which goes straight to the Errors tab. If git couldn't sign in to install the marketplace, Claude Code advises you to sign in and restart.

| What went wrong | Where to go |
|---|---|
| Unwanted rewind | Undo in the `/rewind` menu, right afterward |
| Messages from before a compaction | `o` in the ctrl+o transcript |
| Damaged `~/.claude.json` | Restore option in the dialog |
| Marketplace install failure | `/plugin errors` |